Before approving tiered reading lessons for his school, an assistant principal wants a short list of what must be present in each one, beyond three worksheets.

Rule R5, "Required pedagogical infrastructure," in the ELA reference of Anthropic's `k12-lesson-differentiation` skill supplies that list. Every differentiated lesson must include all four of these elements:

1. A formative check, a concrete prompt to gauge readiness, in the teacher plan and the per-level student materials.
2. An anchor activity, a standard-aligned task for early finishers, in the teacher plan and all three student materials.
3. Flexible-grouping language in the teacher plan, tying tier assignments to this lesson's evidence.
4. Per-level misconception or common error notes in the teacher plan.

A lesson with only three of the four falls short of the rule. R5 adds one further requirement on top of the four: each student material ends with an open-ended or reflective prompt.